**Q: My understanding is that the DocSend connector lets Claude handle the files themselves, like uploading, moving and reading them, and not only look at stats. Correct?**

Correct. The DocSend connector for Claude has six tools that handle content in Dropbox DocSend Spaces, the containers that hold shared documents. Two concern uploads: `upload_file_to_space` and `request_space_upload`. Two reorganize what is already there: `move_space_content` and `rename_space_content`. The remaining two let Claude look at content: `read_document` and `list_space_content`. These sit alongside the connector's other tools for creating Spaces, managing permissions and reviewing engagement. Claude uses them on the DocSend content that you are authorized to access, under your existing access controls.